A Claude data export is delivered by email. Generating the export can involve a small delay, and once processing finishes, a download link goes to the email address associated with the Claude account. The link alone isn't enough to get the file: the user must be signed in to their account to download the data with it.